**Worked example: weighing Claude on Google Cloud for an engineering team**

Suppose an engineering manager is considering Claude on Google Cloud, which runs Anthropic's Claude models on Google Cloud, for coding work. She writes down four questions and records each available answer along with who makes the claim.

*Can Claude take on substantial work?* Anthropic says, of Claude generally rather than a specific version, that it handles complex engineering tasks that would take hours or days. It also says Claude is built for agentic workflows, joining strong reasoning to the conversational quality needed for human-agent collaboration.

*Has a customer reported a result?* Gunjan Patel, Director of Engineering, Office of the CPO, is quoted by Anthropic: "With Claude running on Vertex AI, we saw a 20% to 30% increase in code development velocity…" The manager marks this figure as one company's report.

*What about security?* Patel said that running Claude on Google Cloud's Vertex AI enables his company to hardwire security into code before it ships. Separately, Anthropic describes the offering as "safety at every layer," meaning its safety-focused models combined with Google Cloud's infrastructure, unified governance, and security controls.

*Will costs and reliability hold in production?* Dedicated capacity and prompt caching are both offered. Anthropic says they control costs and maximize reliability, keeping production workloads fast and predictable.

Her finished notes separate Anthropic's descriptions from Patel's customer account.